Ninety seconds, rather than 60, is how long a `browser_batch` call may run before Claude Code 2.1.290 reports a timeout. The same version also removed a project's ability to switch the browser feature on through its settings files, so a user has to enable it through user settings, `/chrome` or `--chrome`. The feature affected by both changes is Claude in Chrome.